Busy executives get a single page at the front of a financial data pack. There they find the business model described in 2-3 sentences, the key investment highlights in 3-5 bullets, and a table of Revenue, EBITDA and Growth covering the last 3 years along with projections. Key metrics are displayed prominently, and an overview of the transaction is added where one applies. This page is the Executive Summary, the first of eight standard Excel tabs that the datapack-builder skill in Anthropic's Investment Banking plugin tells Claude to build.